Investors, go-to-market teams and product builders are the three groups that Crunchbase names when it describes who its Claude marketplace offering is for. The company adds a broader category as well: anyone who needs answers rather than only a set of search results. The offering in question is Crunchbase MCP, which supplies private market data and predictive signals to the AI tools and agents those people already work with.